An MCP server that offers several widgets, such as a picker, a confirm dialog and a progress bar, needs only one copy of the rewritten ext-apps library. That single `bundle` string, made from `@modelcontextprotocol/ext-apps/app-with-deps`, can be produced at build time or once each time the server starts, and then shared by every widget template. The advice comes from `widget-templates.md`, a reference file of the `build-mcp-app` skill in the `mcp-server-dev` plugin.